Marcus teaches an evening web development course and runs Claude Code with the sandbox during live demos. He has configured nothing about networking, and he wonders what decides whether a sandboxed command may contact a package registry or an API he hasn't used before.

Claude Code's `sandbox.network` setting governs this. It is an object in settings.json that controls which hosts, ports and sockets sandboxed commands can reach. The sandbox routes outbound traffic through a proxy, and that proxy applies the lists the object holds. Since `sandbox.network` is unset by default, no domains are pre-allowed, and Marcus's permission mode decides what happens to each new host.

To pre-allow a host before class, he lists it in the `allowedDomains` sub-key:

```json
{
  "sandbox": {
    "network": {
      "allowedDomains": ["github.com"]
    }
  }
}
```